**Moving a Legacy ZDR workload from `/v1/messages` to agents**

Data residency, requested with `inference_geo` on `/v1/messages`, is rated "Yes" for both zero data retention and HIPAA. A team shifting work to Claude Managed Agents can't carry such ratings along, because the platform features table reports Messages API eligibility even though it lists features related to both products, some of them available in just one. Within Managed Agents, features are ineligible for HIPAA readiness and for legacy zero data retention (Legacy ZDR). The only configuration that escapes this rule is self-hosted Managed Agents under Legacy ZDR.